**Runs started by creating a session against a deployment**

Creating a session directly against a Managed Agents deployment starts a deployment run by hand, without the deployment's cron schedule firing it. The Claude API beta distinguishes such a run from a scheduled one with `BetaManagedAgentsTriggerType`, its type for the cause of a deployment run.

```
BetaManagedAgentsTriggerType = "schedule" or "manual"
```

Of those two strings, the one for a run begun through direct session creation is `"manual"`, which the Deployment Runs reference defines as "The run was started manually by creating a session directly against the deployment."